Twenty-five tool calls and nearly 11 queries make up an average session on Anthropic's internal security investigation platform, by the company's report. Anthropic said an analyst could not reasonably carry out that many by hand, and that the platform does so with higher precision. Work that would need hours of manual correlation finishes in three to four minutes. These figures describe CLUE, the detection and response platform whose name stands for Claude Looks Up Evidence.